An hour before a demo, consultant Lucien reinstalls a Claude Code plugin and the install fails with `Could not move the new copy of this plugin version into <path>`. His urgent question is whether the plugin he relied on yesterday still works.

The message itself answers that, because Claude Code states what happened to the copy that was installed before. Lucien reads to the end and looks for one of these cases:

* `The previously installed copy was moved back`: the version he had is still installed.
* `had to be removed first`, `was not moved back`, or `could not be moved back`: that plugin version isn't installed until an install succeeds.
* No sentence of this kind: there was no earlier copy, so the version isn't installed yet.

His message contains `could not be moved back`, so he has to get an install to succeed before he can use that version in the demo.